**Give me a checklist: what can make risk detection not appear at all in a self-hosted Claude Managed Agents console?**

There are seven causes to rule out:

1. **Authorization service:** using your own turns risk detection off.
2. **Tenants:** it's off on a server set up for several tenants or to reject calls with no workspace.
3. **Release:** yours doesn't include risk detection, so upgrade.
4. **Setting:** `risk_detection.serve` is `false`, or on Docker Compose, `.env` sets `CMA_RISK_DETECTION__SERVE`.
5. **Database tables:** the migration must run again.
6. **Database privileges:** the servers' database role needs privileges on the new tables.
7. **Proxy:** every proxy has to pass `/cma-server/console/features` with the caller's `Authorization` header.

Search the server log before restarting. The startup log has messages for causes 2, 5, and 6.